# Worked example: one afternoon of bootstrap token refresh in Claude for Excel

Suppose an analyst uses Claude for Excel through the company's LLM gateway, and the add-in receives its gateway configuration from a bootstrap endpoint. The bootstrap response carries a token and declares that it expires at 14:00. Claude for PowerPoint, Word, and Outlook follow the same logic.

**The normal case.** At about 13:55, five minutes or so before the declared expiry, the add-in calls the bootstrap endpoint again. The token that comes back is applied to the running session, and the analyst does nothing.

**The 13:55 call fails.** A second attempt follows at about 13:56. If that fails too, the waits lengthen, up to 90 minutes between attempts, and the add-in keeps trying until a call succeeds. During this period, user activity adds more attempts: the add-in calls the endpoint before each message the analyst sends, limited to once every 30 seconds. Two messages sent ten seconds apart therefore produce at most one such call.

**The gateway refuses the token early.** Now suppose that at 13:20, well before expiry, the gateway rejects a request as unauthorized. The add-in calls the bootstrap endpoint a single time. If the endpoint returns a different token, the add-in retries the rejected request. The retry depends on the token having changed.

All three cases apply only when configuration comes from a bootstrap endpoint. A gateway token typed into the add-in UI is not refreshed automatically.